**Are skills from MCP servers still a preview feature in Claude Code, and is there a way to get earlier answers out of `claude -p` JSON output?**

They are no longer a preview. Claude Code 2.1.353 made skills from MCP servers generally available.

On the second point, 2.1.353 also added a field named `earlier_results` to the JSON that print mode returns. It applies when background work starts another turn, and it holds the answers from the earlier turns. You get it with this command:

```bash
claude -p --output-format json
```

A script whose run spans more than one turn because of background work can read the earlier answers from `earlier_results`.